Each time a "done" update arrives from her MCP server, Leila's invoice-processing client makes one more call to fetch the output. A background loop also checks every job on a timer. She wants to know whether either is required.

Neither is, under the MCP Tasks Extension (SEP-2663, created 2026-04-27, Final). A task is asynchronous work that a server returns in response to `tools/call`. A `notifications/tasks` notification includes the full task object, so a subscribed client gets the complete task state and the final results without polling `tasks/get`. Polling alongside a subscription remains allowed: clients MAY continue it but need not.

Leila can read `result` straight from the completed notification and drop the follow-up call. This works for tasks whose IDs the server acknowledged after her `subscriptions/listen` request, since pushing updates is optional for servers. The current MCP specification covers changes made after finalization.